A C# console helper for a tabletop game master lets Claude total damage rolls with a tool while narrating. The developer printed every streamed event and got far more than the narration. She wants only the words.

With the beta tool runner in the Claude C# SDK, the helper that runs tools automatically, `runner.Streaming()` yields events for each API call. Two checks isolate the text. `TryPickContentBlockDelta` tests whether the event is a content block delta, meaning an incremental piece of content, and `Delta.TryPickText` tests whether that piece is text.

```csharp
await foreach (var stream in runner.Streaming())
{
    await foreach (var streamEvent in stream)
    {
        if (
            streamEvent.TryPickContentBlockDelta(out var deltaEvent)
            && deltaEvent.Delta.TryPickText(out var textDelta)
        )
        {
            Console.Write(textDelta.Text);
        }
    }
    Console.WriteLine();
}
```

When both checks pass, `textDelta.Text` holds the fragment to write.